**Browser use toolset: placing `cache_control`**

The browser use toolset appears in a Claude API request as a toolset entry whose members load as one definition. To cache that definition, add the prompt caching marker to the toolset entry itself:

```json
"cache_control": { "type": "ephemeral" }
```

The breakpoint then lands after the toolset's definition. A member's `configs` entry is the wrong location, and the API does not accept `cache_control` there. Each marker counts toward the request's limit of four breakpoints.